Hugging Face Skills lets users invoke its skills with natural language prompts. The plugin's listing in the Claude plugin marketplace offers four examples: "Train a model on my dataset using SFT", "Create a new dataset for instruction tuning", "Run evaluations on my model and update the model card", and "Query this Hugging Face dataset with SQL". SFT, in the first example, is one of the methods covered by the plugin's model training skill.